A developer on Claude Platform who prefers a programmatic route for supplying the organization's own encryption key has one available. Both steps, adding the key and attaching it, can be carried out by API. The key in question is a customer-managed encryption key (CMEK), held in the customer's cloud key service and used by Anthropic on certain data at rest. The interface that does this on Claude Platform is the Admin API.